`us.anthropic.claude-sonnet-5-5` is the model identifier that appears when the sample Managed Agents session is retrieved from Amazon Bedrock. Next to it, the effort level is written as an object, `{"type": "low"}`, and the speed as the string `standard`, with an `inference_geo` field alongside. These values occupy the `id`, `effort` and `speed` fields of the agent's `model` object in the example response of Get Session (Amazon Bedrock), a beta endpoint of the Claude API.